An antiques forum built in PHP has Claude describe photos' captions of old weapons and tools for its listings. The site owner wants a log line each time a declined request is about to be retried, showing which backup was chosen.

The PHP SDK's `RefusalFallbackMiddleware`, its beta client-side refusal fallback middleware, has a hook for this. The `onFallback` option, available only in PHP and unset by default, is called before each retry with three things: the refused message, the fallback entry about to be applied, and that entry's index in the list.

The middleware's state can be supplied in either of two places, the `fallbackState` request option or the constructor's `state`:

```php
$state = new BetaFallbackState();
```

Logging the index shows how far down the list a request has gone.